**Our developers keep skills in `.claude/skills` and use them from Code sessions in Claude Desktop. Since it's the same app, scanning covers them, correct?**

Not correct. Skill scanning in Claude Desktop on third-party (3P) doesn't cover skills that aren't saved in the app. Claude Code skills that live in `.claude/skills` folders on the device are an example of that category, so the app never scans them. They can still be active: a Code session in Claude Desktop loads those skills too. A developer working in a Code session may therefore be using skills from `.claude/skills` that no scan has reviewed, even with scanning turned on for your organization.